**How the size of an edit affects trust and speed**

A client judges a contract review partly by the size of its edits. Small, targeted changes suggest careful reading, and a wholesale replacement raises the doubt that anyone read the draft. Narrow edits, such as a struck word, an inserted phrase or a reorganized subclause, also tell the counterparty "we have specific asks," and they get read, understood and accepted more quickly. This reasoning lies behind the rule "When in doubt, smaller," which the `vendor-agreement-review` skill in Anthropic's claude-for-legal GitHub repository gives Claude for redlining vendor agreements.